**Need the model IDs that work with extended thinking**

*Building an allowlist for our gateway. Which model IDs support `budget_tokens`? I assume it's every Claude model.*

It isn't every model. Extended thinking, the Claude API setting that fixes a thinking budget through `budget_tokens`, has five supported models:

- `claude-mythos-preview`
- `claude-haiku-4-5-20251001`
- `claude-opus-4-6`
- `claude-sonnet-4-6`
- `claude-opus-4-5-20251101`

A model that has no extended thinking rejects `thinking.type.enabled` with a 400 `invalid_request_error`, and the message points you to `thinking.type.adaptive` and `output_config.effort` instead. Keep in mind while writing the allowlist that extended thinking is a deprecated setting for earlier models, intended for use where adaptive thinking isn't available.